**Q: Someone told me the PostHog connector for Claude can only fetch dashboards and has nothing for changing them. Is that so?**

That's mistaken. The PostHog connector's Claude marketplace listing says you can build and manage dashboards, and it names seven dashboard tools:

- `dashboard-create`
- `dashboard-get`
- `dashboards-get-all`
- `dashboard-update`
- `dashboard-delete`
- `dashboard-reorder-tiles`
- `add-insight-to-dashboard`

Only two of those names contain "get." The others refer to creating, updating and deleting a dashboard, reordering its tiles, and adding an insight to it. Two names break the usual `dashboard-` pattern: `dashboards-get-all` is plural, and `add-insight-to-dashboard` puts the verb first.